**The `strip` parameter of `extract_between_tags`**

`strip` is the optional third parameter of `extract_between_tags`, the Python helper that the Claude Cookbook recipe "Prompting Claude for JSON mode" (March 3, 2024) uses to pull JSON out of XML tags in Claude's reply. Its default is `False`, so matches are returned exactly as found. When it is true, the function applies `.strip()` to each extracted match.

```python
import re

def extract_between_tags(tag: str, string: str, strip: bool = False) -> list[str]:
    ext_list = re.findall(f"<{tag}>(.+?)</{tag}>", string, re.DOTALL)
    if strip:
        ext_list = [e.strip() for e in ext_list]
    return ext_list
```